# Configuration review: a proposed Claude Tag rollout

An admin drafted this plan for Claude Tag settings at `claude.ai/admin-settings/claude-tag`. A scope is a channel, a workspace, or the whole organization.

> 1. Turn on "Enable Claude Tag" on the **Slack** page.
> 2. Set the organization's version to **Inherit**.
> 3. Leave `#ops` on **Legacy (disabled)**, and move `#sales` to it too.
> 4. Use the Environment setting to choose the Claude model.
> 5. Add auto mode allow rules to block risky actions.

**Item 1: right setting, different label.** The setting turns Claude on or off in a scope, but on the organization-wide **Slack** page the switch reads **Respond in all channels** or **Respond in channels**.

**Item 2: not available there.** **Inherit** is a version choice for a workspace or a channel. For the organization, set **New**.

**Item 3: reject both halves.** `#sales` can't be moved, because **Legacy (disabled)** can't be selected. Leaving `#ops` on it has a cost: mentioning Claude in that channel gets a notice or no reply in place of an answer. Set `#ops` to **New** or **Inherit**.

**Item 4: two settings are confused.** Environment picks the cloud environment that a scope's sessions run in. The Claude model that handles those sessions is chosen with the Model setting.

**Item 5: the rules work the other way.** Auto mode allow rules don't block anything. They pre-approve actions in a scope's sessions that Claude's permission checker would otherwise flag or stop, so list only actions the team wants to go through.

Whoever applies the corrected plan needs, for most of these controls, the Owner role or, on the Enterprise plan, the **Claude Tag Admin** permission.